**Owner lock and `--capacity` on a Claude Code self-hosted runner**

The owner lock limits a runner, the process that executes sessions in a Claude Code self-hosted environment, to one owner at a time. An owner is a user's account or a Claude Tag agent. Whichever session the runner picks up first sets the lock, and afterward it runs up to `--capacity` concurrent sessions for that owner alone. As a result, the minimum fleet size equals the number of owners you expect to be active at once, users and Claude Tag agents both counted. Self-hosted environments are in public beta on Team and Enterprise plans.